Only eight connection keys can vary per user through extension attributes when Claude for M365 uses its default sign-in. Six hold ordinary settings: `gateway_url` for an LLM gateway, `aws_role_arn` and `aws_region` for Bedrock direct, and `gcp_project_id`, `gcp_region`, and `google_client_id` for Vertex AI direct. The other two, `gateway_token` (gateway) and `google_client_secret` (Vertex AI), are credentials best kept out of attributes. This fixed list comes from Anthropic's Microsoft Entra application, through which the add-in signs in by default.